Seeing a customer's browser through the Zoom Cobrowse SDK requires an agent to have two things: a role_type=2 JWT fetched from the developer's server, and the customer's 6-digit PIN. The token goes with the iframe that points to the Zoom agent portal, and entering the PIN leads to the `session_joined` event. While connected, the agent has annotations, remote assist and zoom available, and a click on "Leave Cobrowse" exits the session. These steps form the agent flow described by the zoom-cobrowse-sdk skill in the partner-built Zoom plugin of anthropics/knowledge-work-plugins.